# Design note: units and missing values in a Code Review spend history

Our internal dashboard charts Claude Code Review limits over time from the Claude Compliance API feed (`GET /v1/compliance/activities`). These decisions govern how it stores `claude_code_review_config_updated` activities.

**Two limits, two units.** `per_review_limit_usd` is a string that gives the per-review spend limit in USD. `repo_monthly_limit_usd_cents` is a number that gives the default monthly limit in US cents, so we divide it by 100 for display. That default covers each repository that has no limit of its own. When no default is set the field is absent, and we store "no default", never zero.

**A missing earlier value has a different meaning per field.**

| Field | Absent when |
|---|---|
| `previous_enabled`, `previous_show_tips` | no configuration existed before the update |
| `previous_environment_id`, `previous_model`, `previous_per_review_limit_usd`, `previous_review_level`, `previous_verification_enabled` | no configuration existed, or that value was not set |
| `previous_repo_monthly_limit_usd_cents` | a default wasn't set |

We therefore detect a first-time setup from `previous_enabled`, not from a missing `previous_model`.

**Verification needs three states.** `verification_enabled` reports whether the verification stage of code review is enabled for the organization. Its absence means that the organization has expressed no preference and the default applies, so we keep true, false and "default" distinct.

**Promotions are a separate activity.** `claude_code_review_promo_enrolled` appears when an organization admin enrolls in a Code Review promotion, for instance by claiming promotional credits. We annotate the chart with its required `promo_id` and, when present, the date-time `expires_at`, the moment the promotional access or credits expire.